# Reference: four Claude Code messages reworded in versions 2.1.310 and 2.1.311

### "Connection dropped"
*Changed in 2.1.311, October 26, 2026.* This API error began naming the first place to investigate, which is the proxy or gateway in use, or else the VPN or firewall. The improvement covered the Anthropic API only. People on Bedrock, Vertex and Foundry kept the earlier message.

### Teleport compaction warning
*Added in 2.1.311, October 26, 2026.* Compaction replaces part of a conversation with a summary. When `/teleport` or `claude --teleport` loads a compacted cloud session from its last compaction, Claude Code started showing a warning. It means the local copy lacks the messages that were summarized.

### MCP tool call timeout with an unanswered elicitation
*Changed in 2.1.310, October 23, 2026.* An MCP (Model Context Protocol) server can ask for input in the middle of a tool call, which is called an elicitation. If the call times out in a non-interactive session while that question is still open, the revised error carries two points for Claude: no answer arrived, and the call should not be repeated.

### Sandbox startup warning on Linux
*Changed in 2.1.310, October 23, 2026.* Ubuntu's AppArmor restriction on user namespaces can stop bubblewrap from starting the sandbox. When that is the cause, the startup warning began identifying the restriction and describing how to lift it. The `/sandbox` command received the same explanation, so it can be read again after startup.

If one of these situations produces a message without the details described here, run `claude --version` and compare the result with the version listed for that entry.